A developer's refactoring tool has two stages: Claude first drafts an approach, and later it edits files freely once the developer agrees. He turned on the flag that allows skipping permission checks, and after an upgrade he was surprised that file writes during the drafting stage reached his approval code.

This is intended behavior in the TypeScript Claude Agent SDK. Version 0.3.269 changed plan mode to route writes through `canUseTool`, the host's permission callback, even when `allowDangerouslySkipPermissions` is set. From that version, the flag only enables switching to the `bypassPermissions` mode later.

His tool should therefore expect `canUseTool` to be consulted for writes while the session is in plan mode. He keeps `allowDangerouslySkipPermissions` set so that the session can move to `bypassPermissions` when the second stage begins.